**`status` and `deleted_at`: fields that local sessions lack**

`status` and `deleted_at` are both missing from Compliance API local session objects, which describe Claude Enterprise sessions run on users' machines. Such a session has no server-side lifecycle, and retention governs whether it is visible. The missing `deleted_at` matters for Claude for Microsoft 365 and the Claude add-ins for Google Docs, Google Sheets and Google Slides: deleting a conversation there is a client-only action that the API does not reflect. The session remains in the list until retention removes it.